**Producing an invoice template as a PDF**

For a billing application that needs an invoice layout in PDF form, a prompt as brief as "Generate a PDF invoice template" can be sent to the Claude Messages API. The request also carries an Anthropic-managed Agent Skill and enables the code execution tool, using a model that supports that tool. In Python SDK terms, the two extra arguments are:

```python
container={"skills": [{"type": "anthropic", "skill_id": "pdf", "version": "latest"}]},
tools=[{"type": "code_execution_20260521", "name": "code_execution"}],
```

The Skill suited to this format is the one whose `skill_id` is `pdf`.